**How to read a miniprotein design panel against the Binder Gauntlet back-tests**

The `binder-gauntlet` skill designs and checks de novo miniprotein binders. Its back-tests, computed on the public PD-L1 target, describe the scoring instrument and give a yardstick. Use them in this order.

1. **Apply the floor and the ceiling.** The screen averages ipSAE interface confidence from ESMFold2 (fast and full configurations) and Protenix. A design level with the negatives has failed. One level with the binder anchors, the known-binding PD-1 controls, has earned a protein scientist's look and nothing more.

2. **Discount very high scores.** Designed helical miniproteins should be expected to outscore every real binder in the PD-L1 table, which does not mean tighter binding. The programs trust idealised de novo proteins folded from one sequence most, and natural domains and antibody loops least. Alignment-free folding of the binder favours de novo proteins, and a panel selected with the same programs scores well by construction.

3. **Do not rank.** Avoid ordering designs by "strength" on this score, and never set them against antibodies: three of five antibody-derived binders, and three of four marketed ones, were missed.

4. **State the sample size.** The benchmark has nine binders in four formats, thirteen presumed (unassayed) negatives and no error bars, and each antibody variable region's two orientations are one observation. The single-chain constructs are the guide's own, and the KN035 tested (camelid framework, PDB 5JDS) may differ from the domain in marketed envafolimab.

5. **Compare developability descriptors with the reference panel.** The back-tests state that de novo miniproteins have no validated computational rule set and that IgG-calibrated antibody rules do not transfer to 6–13 kDa helical bundles. The skill's Part B (Principle 4) reports your designs' descriptors beside ranges computed for public small proteins. None of those ranges is a pass line.